Diego's startup turns site-inspection notes into construction reports, and his team has been stuck for a week on a technical problem in how they use Claude. He would like to talk it through with someone at Anthropic, and he works from a city far from any tech hub.

Members of Claude Startups, Anthropic's program for founders building companies on Claude, are able to book virtual office hours with Anthropic's Applied AI team. Because the sessions are virtual, Diego's location is no obstacle. Anthropic listed this benefit in its October 6, 2026 announcement under the heading of staying close to Anthropic, as part of a support system that includes solving technical problems with its team. Diego would need to be a member, and an October 13, 2026 update said the current cohort was full.